**The Desktop app and held cross-session messages**

The Desktop app can't display the approval dialog that Claude Code opens in an interactive terminal session when its default rules hold a message from another of your sessions. A held message in the Desktop app waits until the `dialogExpiry` deadline, which defaults to five minutes. This matches how non-interactive sessions such as `claude -p` treat a held message.